**Q: Isn't MCP text only? I want a chart or a form to show up right in the conversation.**

The Model Context Protocol (MCP) has an extension for exactly that. MCP Apps provides interactive UI elements that are rendered inline within conversations, with charts, forms and video players as examples.

Whether you can use it depends on both ends of the connection. MCP Apps is an optional extension beyond the core protocol, so it is opt-in and requires explicit support from the client as well as the server. The 2026-07-28 specification has the two negotiate through capabilities, which clients declare on each request and servers declare in their `server/discover` result.